# Decision guide: which operational plans change when you adopt Claude Sonnet 5.6?

Answer each question about your current Claude Messages API setup to see what needs attention.

**Do you hold a Priority Tier commitment?** Claude Sonnet 5.6 has no Priority Tier support. Teams moving from Claude Sonnet 4.6, Claude Sonnet 4.5, Claude Sonnet 4 or Claude Haiku 4.5 should plan capacity without it.

**Do you run Claude Sonnet 5.5 on the Claude API?** Its rate limits, custom ones included, are shared with Claude Sonnet 5.6. Because Claude Sonnet 5.6 has a ramp limit of its own, large volumes should move over gradually.

**Do you replay stored conversations from more than one account?** Thinking blocks, which hold the model's earlier reasoning, are tied to an account on Claude Sonnet 5.6. They function in the producing account and in linked accounts, and the API drops them everywhere else. Route each stored conversation through the account where it originated.

**Did you skip prompt caching because your prompts were short?** Check them against the minimum cacheable prompt length:

| Model | Minimum tokens |
| --- | --- |
| Claude Sonnet 5.6 | 512 |
| Claude Sonnet 5, Claude Sonnet 4.6, Claude Sonnet 4.5, Claude Sonnet 4 | 1,024 |
| Claude Haiku 4.5 | 4,096 |

A prompt of 800 tokens is cacheable on Claude Sonnet 5.6 and on none of the other models in the table.

**Do you need new instructions or tools midway through a conversation?** Claude Sonnet 5.6 accepts added system messages at that point and supports changing tools in beta. Both are gains over Claude Sonnet 5, Claude Sonnet 4.6, Claude Sonnet 4.5, Claude Sonnet 4 and Claude Haiku 4.5.